**Keeping a declined query out of the history (TypeScript MCP client)**

Every request from the Model Context Protocol's TypeScript tutorial client (SDK 2.0.0 or higher, calling `claude-haiku-5-5`) includes the stored conversation, so a declined query left in it would be sent again with the next question. To prevent that, `processQuery` records the history's length before adding the query and restores it later:

```typescript
const historyLength = this.messages.length;
this.messages.push({ role: "user", content: query });
// after a declined answer:
this.messages.length = historyLength;
```

The output gains "[The model declined to answer; the query is not kept in history]" and the loop ends. The trigger is a Messages API response with `stop_reason === "refusal"`.